**Q: I have the ID of one MCP tunnel. How do I look up just that tunnel through the Claude API?**

Use the Get Tunnel endpoint, `GET /v1/tunnels/{tunnel_id}`. You put the tunnel's ID in the path, and the Claude API fetches that single MCP tunnel for you.

Get Tunnel belongs to the Tunnels API, which is in research preview, so the request has to carry the beta header `anthropic-beta: mcp-tunnels-2026-06-22`. Research preview also means the API may change without a deprecation period.

```bash
curl https://api.anthropic.com/v1/tunnels/$TUNNEL_ID \
    -H 'anthropic-version: 2026-10-21' \
    -H 'anthropic-beta: mcp-tunnels-2026-06-22' \
    -H "Authorization: Bearer $ANTHROPIC_API_KEY"
```

Set `TUNNEL_ID` to your tunnel's ID, which has the form `tnl_...`.